Pyright is the Python language server that the pyright-lsp plugin for Claude Code is built on. It is published under the package name `pyright` in two registries: npm, at `https://www.npmjs.com/package/pyright`, and PyPI, at `https://pypi.org/project/pyright/`. Its GitHub repository is `microsoft/pyright`, found at `https://github.com/microsoft/pyright`. The plugin's README links to all three locations as places for more information.